**Topics in Anthropic's Zero Trust guide for agents?**

Anthropic's guide "Zero Trust for AI agents" lists four. It covers how to establish secure foundational capabilities through a tiered framework, and how to identify trending threats along with practical mitigation strategies. It also covers how to build an implementation workflow for deploying agents securely, and how to run defensive operations at the speed that autonomous threats demand. Together these topics serve the guide's stated aim, which is to show how to apply Zero Trust to agentic deployments while addressing current threat vectors.